On Friday a developer edited the system prompt, rewrote two tool descriptions and changed some parsing code in her code-review assistant, which runs on the Claude API. The test score rose four points. On Monday a teammate asks which edit helped and whether a shorter prompt was ever tried. She cannot answer either question.

The `/claude-api hillclimb` workflow treats both gaps as failures of discipline. It guides hill-climbing on an eval: running a fixed scored test, reading failures, changing the codebase and running again. The loop is simple, and part of what makes it work is knowing which change produced which effect and keeping a clean record of what was tried.

For her assistant, that means tying each round's score movement to an identifiable change and writing down every attempt with its result. The teammate's questions can then be answered from the record.